# Troubleshooting: An MCP Client Shows Outdated Lists Over HTTP

**Symptom.** A Model Context Protocol (MCP) client using an HTTP-based transport fetches a server's tools or resources once and never notices later changes.

**Likely cause.** A client that depends only on push notifications needs a long-lived SSE (server-sent events) stream to receive them over HTTP. Many clients and servers have trouble supporting such streams, and without one the change message has no way to arrive.

**First check.** Confirm which notification signals a change for the data that went stale:

| Data fetched with | Change announced by |
| - | - |
| `tools/list` | `notifications/tools/list_changed` |
| `prompts/list` | `notifications/prompts/list_changed` |
| `resources/list` | `notifications/resources/list_changed` |
| `resources/templates/list` | `notifications/resources/list_changed` |
| `resources/read` | `notifications/resources/updated` |

The two resource listing methods share one notification, while `resources/read` uses a different one.

**Remedy.** SEP-2549 (created 2026-04-09, Final) was designed for this situation. Its goal is to make SSE streams an optional optimization, with the protocol functioning without them. The server includes a time-to-live (TTL) in the `ttlMs` field of the result, telling the client how long the response may be considered fresh before a re-fetch. The client caches the result for that period and requests it again once it is stale and needed, which reduces its reliance on server push. The addition is fully backward compatible.

**What to keep.** Working notification handling does not need to be removed. The TTL supplements notifications, and both mechanisms can coexist.

**Caveat.** SEP-2549 is a record of the accepted design. Exact current requirements are in the MCP specification and its changelog.